# Code review: a Claude Opus 5 request retargeted at Claude Opus 5.6

A pull request changes the model ID in a Python service that calls the Messages API. The submitted call is below.

```python
client.messages.create(
    model="claude-opus-5-6",
    max_tokens=16000,
    thinking={"type": "disabled"},
    messages=[{"role": "user", "content": "..."}],
)
```

**Blocking: the `thinking` argument.** Claude Opus 5.6 answers `{"type": "disabled"}` with a 400 error, because thinking cannot be switched off on this model. Only two forms are valid, omitting the field or using type `"adaptive"`, and both leave adaptive thinking running.

**Suggested change.** The author disabled thinking on Claude Opus 5 to spend fewer tokens. The counterpart on Claude Opus 5.6 is a lower effort level, set in `output_config`:

```python
client.messages.create(
    model="claude-opus-5-6",
    max_tokens=16000,
    output_config={"effort": "low"},
    messages=[{"role": "user", "content": "..."}],
)
```

**Before merging, search the rest of the service for three other settings.** Each can produce a 400 error on Claude Opus 5.6:

1. Sampling parameters. Requests must leave out `temperature`, `top_p` and `top_k`.
2. Prefill, meaning an assistant turn written in advance and placed last in `messages`. The list must not end with one.
3. Forced tool calls. The `tool_choice` type has to be `auto`, which is the default, or `none`. Where the service needs Claude Opus 5.6 to call a tool, it should ask for the call in the prompt.